**Worked example: five calls judged by Claude Code's privacy mod**

Claude Code's privacy mod refuses a tool call that pairs the signed-in account's email address with a word that declares who is calling. The five calls below each contain that address.

**1. Write creates a script that imports with `from edgar import` and passes the address by position**, in this manner:

```
Downloader("Acme", address)
```

The mod tests what Write, Edit and NotebookEdit are writing. No keyword labels the address, but the `IDENTITY_WORD` list holds site words for this case: `sec_edgar`, `edgartools`, `browse-edgar`, `from edgar import`, `import edgar` and `sec.gov`. The call is refused, as it would be for `set_identity`, `--identity`, `mailto=` or `EDGAR_IDENTITY=` (matched by `identity=`).

**2. Write saves a note with the address and the bare name `edgar`.** It passes, because a person or a home folder can have that name. The file's path is not tested either.

**3. Edit changes text in which `old_string` and `new_string` both hold the address and `set_identity`.** It passes. A refusal needs `new_string` to meet the test while `old_string` doesn't, since a line the file already holds adds nothing when carried over.

**4. WebFetch is given a `url` with the address in it.** It is refused without any second word, as the URL is what goes out.

**5. An `mcp__*` tool whose full name includes `draft` receives the address and a `sec.gov` link.** The whole input is read, keys included. For names that include `mail`, `message`, `draft` or `event`, though, `sec.gov` and `browse-edgar` don't count, because a link in a message isn't a request to the site. With no other word present, the call passes. A settings `mcp_tool` hook's own call passes as well.